**How often `[claude-code:unrecognized_model]` is written**

`[claude-code:unrecognized_model]` is the prefix of the line Claude Code writes when it sends a request for a model ID it doesn't recognize. The line appears once per model ID per process, so repeated requests with the same ID in one process don't repeat it. Each further unrecognized ID gets a separate line, for example an ID used by a subagent or by Claude Code's background functionality.